**If my workers are all in locked-down containers, is every bit of agent-written code contained on a self-hosted Managed Agents deployment?**

Not every bit. Self-hosted Claude Managed Agents has dynamic workflows, a feature in which agents write scripts that execute in your server's own process. Those scripts run outside any sandbox, so the containers around your workers (the programs that run the agent's shell and file tools) don't enclose them.

Dynamic workflows are on by default, which means the feature is active even if you never enabled it. Review how workflows run on your server, `cma-server`, as part of your security work, since securing that server is your responsibility when you host the service.